**Keeping a member off unified Claude on the Enterprise plan**

Blocking unified Claude, which merges chat with Cowork, costs a member all chat access after the organization's deprecation date for the separate chat and Cowork experience. The method is to take the Chat capability out of every custom role the member holds in the Claude Enterprise organization. An admin who wants narrower limits can leave Chat in place, because Claude in Chrome, Computer access, scheduled tasks, and connectors all remain controllable through custom roles after that date. This applies only to organizations that have been given such a date.